# Design note: sizing a reference library for a classic Claude project

A product team plans to load its manuals, screenshots and notes into one project in Claude. This note covers classic projects only, because the new version of projects has different limits.

**Four separate ceilings**

1. *Per file:* 30MB. Any manual above that size can't go in as it is.
2. *File count:* 2000 files stored in their original format, such as PDFs and images.
3. *Storage:* 10GB of stored files per project. Copies made by Claude, thumbnails for example, are included in the total.
4. *Total content:* a limit displayed in the project's capacity bar, which may be reached before the count or storage limits.

**Counting the library**

The team has 600 PDFs, 900 screenshots, 300 files synced from GitHub and 50 pasted notes. Only the PDFs and screenshots count toward the 2000-file limit, giving 1500. Files synced from GitHub or Google Drive, pasted text and files converted to text are excluded from that count.

**Watching the capacity bar**

Being under 2000 files and 10GB doesn't guarantee room, so the team checks the bar while uploading. Switching models won't help, since the content limit is identical whichever model is selected. The team is on a paid plan, where a project can usually hold more than Claude's context window because Claude automatically searches larger projects.

**Known gap**

Several notes are DOCX files with embedded wiring diagrams. Claude extracts only text from non-PDF documents, so it will be unable to read or interpret those diagrams.